**Which entry type matches which built-in Artifact type?**

Anthropic's built-in Artifact types include Slides, Design, Design systems, Claude Docs, Motion and Dashboards. An organization has a separate setting for each one that lets members create it. When one of those settings changes, the Claude Compliance API (`GET /v1/compliance/activities`) records it as an entry in the `updates` array of a `ClaudeOrganizationSettingsUpdated` activity. The table pairs each question with the `type` value that answers it.

| To learn when this setting changed | Look for this `type` |
|---|---|
| Members creating Slides | `artifact_type_slides_enabled` |
| Members creating Design | `artifact_type_design_enabled` |
| Members creating Design systems | `artifact_type_design_systems_enabled` |
| Members creating Claude Docs | `artifact_type_docs_enabled` |
| Members creating Motion | `artifact_type_motion_enabled` |
| Members creating Dashboards | `artifact_type_dashboards_enabled` |

Three choices are easy to get wrong.

If the question is about Claude Docs, the identifier contains only `docs`. The word "Claude" is part of the type's name but not part of `artifact_type_docs_enabled`.

If the question is about Design systems, choose `artifact_type_design_systems_enabled`. Design and Design systems are two Artifact types with two settings, so a filter on the prefix `artifact_type_design` would mix them together.

If the question is about the Claude Design setting, none of these six types answers it. The setting behind `artifact_type_design_enabled` lets members create the Design Artifact type, and it is separate from the Claude Design setting. An `artifact_type_design_enabled` entry is evidence about the Design Artifact type only.